**Q: The cost column in my claude-api skill eval report reads `$0.000` on every row. I figured my Claude calls were just so cheap they rounded to zero. Can I report that?**

Don't report it. In the full eval report viewer built by `build-report.mjs`, a perf column (a performance figure such as cost) that is full of `$0.000` or `0` means your eval runner didn't emit that field. The zeros indicate missing data, so they tell you nothing about what the calls cost.

Every perf column should carry a non-trivial value. Update the runner so that it writes the field, then rebuild `report.html` and look at the column again. Scan the other perf columns at the same time, because a column of plain `0` values has the same cause.